The `workflow_run.status_ended` branch does bookkeeping only in a Claude Managed Agents (beta) client that follows dynamic workflow runs. It drops the run's ID from the open set, logs the result type, and lets the loop read the next event. This Python branch contains no `break`:

```python
case "workflow_run.status_ended":
    open_runs.discard(event.workflow_run_id)
    print(f"Run {event.workflow_run_id} ended: {event.result.type}")
```

The loop finishes later, at a `session.status_idle` with stop reason `end_turn` and no run open, or at `session.status_terminated`.